A supporting question, in a social studies lesson from Anthropic's `k12-lesson-plan-creation` skill, is the narrower question that the single lesson investigates. It is one of the 3–5 that would make up the full unit under the unit-level compelling question. The plan's "Lesson goals & background for the teacher" then lists 1–2 SWBATs ("students will be able to" goals), specific assumed prior knowledge, 2–3 anticipated challenges (what students do / why it happens / teacher move), and 4–6 key vocabulary terms defined at grade level and introduced when the lesson needs them.